# Two `while` loops compared: streaming and tool use in Rust

Programs on the beta Anthropic Rust SDK often contain one of two loops. They look alike on the page and do different jobs.

**The event loop** reads a single reply in pieces. It starts from `create_stream()`, which returns events as they arrive, unlike `create()`, which returns the message once it's finished. Large `max_tokens` values need the streaming method, because the SDK returns an error when such replies aren't streamed.

```rust
let mut stream = client.messages().create_stream(params).accumulate().await?;
while let Some(event) = stream.try_next().await? {
    if let Some(text) = event.text_delta() {
        print!("{text}");
    }
}
let message = stream.final_message().await?;
```

It ends when `try_next()` has no more events. By then the text has been shown live, and `message` holds the full reply, including `message.usage.output_tokens`.

**The tool loop** sends a new request on each pass. Here `GetWeather` is the tool's input type, a struct with a `city: String` field, and `params` was declared with `let mut` and includes the tool.

```rust
let mut reply = client.messages().create(&params).await?;
while reply.stop_reason == Some(StopReason::ToolUse) {
    let results = reply
        .tool_uses()
        .map(|call| {
            let GetWeather { city } = call.parse_input()?;
            Ok(call.result(format!("It's sunny in {city}")))
        })
        .collect::<anthropic::Result<Vec<_>>>()?;
    params = params
        .add_message(reply)
        .add_message(MessageParam::user(results));
    reply = client.messages().create(&params).await?;
}
```

It ends when the stop reason is no longer `ToolUse`. Each pass maps over every tool call in the reply and collects one result per call. The conversation then grows in a fixed order: Claude's reply, followed by a user message that holds the results.